A developer at an equipment-rental company has a rate sheet and a folder of customer stories ready for her agent team. She wonders how each helper will know which files to open.

The Claude Cookbook multiagent recipe for Claude Managed Agents (beta), published May 3, 2026, puts the location in each specialist subagent's system prompt. The case-study picker's prompt opens with "The case study library is in /mnt/user-data/case_studies/." The pricing modeler's prompt opens with "Pricing rules are in /mnt/user-data/pricing_rules.md."

Those paths match the mount paths that the recipe's Python code assigns when it uploads the files:

```python
import os

resources = []
def mount(path, content):
    f = client.beta.files.upload(file=(os.path.basename(path), content.encode(), "text/plain"))
    resources.append({"type": "file", "file_id": f.id, "mount_path": path})
```

Here `client` is `anthropic.Anthropic()`. She picks a path for each file and names it in the prompt of the helper that reads it.